Suppose a project already has a `verify` skill, and a second one lives at `../cli/.claude/skills/verify/SKILL.md`, outside the project. Claude Code v2.1.309 or later names the second one `/cli:verify`, taking the prefix from the folder `cli`. The same prefixing happens when the existing skill is an enterprise or personal skill, or comes from a directory that was added before. This rule covers added directories outside the project, here brought in with `--add-dir ../cli`.